**Must I freeze releases while one build's scan is unresolved?** *Our Claude Plugins API release pipeline has been running for a while. Tuesday's build is held up by its content scan and Wednesday's is ready. I thought I had to clear the first before sending the second.*

No freeze is needed, and you can still upload later builds. Members aren't affected by the wait: after setup the plugin is pinned, so they keep the served version in the meantime.

To look at Tuesday's build again, have a later run skip the upload and start at the step that checks the new version's scan, using the version ID you kept. Any upload you make, including a fix, goes in as the next build. Once you promote a later build, such as Wednesday's, stop checking Tuesday's.